**Q: A developer signed in to our organization from Claude Code, but none of our Enterprise Admin Console settings took effect. His machine's `managed-settings.json` only holds a proxy variable, so I figured it would merge with the console. What's going on?**

That single proxy variable is enough to cause this. If a computer has any Claude Code managed settings (a `managed-settings.json` file, a macOS MDM profile, or a Windows registry policy outside `HKCU`), Claude Code in the terminal and in VS Code ignores the Enterprise Admin Console completely. The number of settings makes no difference.

The exception is when those managed settings name your Claude Desktop third-party (3P) organization. Either name the organization in them, or move the settings into the console and remove all of them from the computer.